**My agent feels sluggish and I suspect one tool is either slow or failing a lot. Can I confirm that without tallying events by hand?**

For a Claude Managed Agents (beta) session, the Claude Console does that tally for you. Open the session viewer, go to the Inspector side panel, and pick the Tools tab. It lists the tools configured for the session's agents, with call counts, failures and median duration. A high median points to a slow tool, and the failure figure points to an unreliable one. Selecting a tool brings up its calls, and from there you can jump to a particular call in the transcript to read its input and result.